For reading a Confluence page as rendered HTML with its macros expanded, Anthropic's confluence-api skill (claude-tag-plugins) rates `view` as best, though its URLs are relative. Absolute URLs come from `export_view`, an anonymous user's version of that export comes from `anonymous_export_view`, and inline styles come from `styled_view`. The skill advises avoiding the internal `editor` format. None of these five formats can be used on a write.

```
GET /api/v2/pages/{id}?body-format=view
```